**Throwaway browsers and the six-step threshold**

A throwaway browser is the only safe target for an SDK browser toolset driver (beta, Python and TypeScript) until six safety steps are done: URL policy, request interception, container egress policy, confined uploads and downloads, `confirm` gating, and per-session isolation. The reason is that the next action of a supported model, such as `claude-opus-5-6`, depends on the pages it reads. A page, or text injected into it, can try for internal services, host files, or actions with real effects.